`multiagent_20261001` agents in Claude Managed Agents (beta) give up their advisor, the model that the primary thread consults mid-turn, through an update that sets `multiagent` to this value:

```json
{"type": "multiagent_20261001", "advisor": {"type": "disabled"}}
```

The explicit `disabled` value is required, because an update with no `advisor` member leaves the existing advisor in place. This block suits only an agent that already has this type. An agent on the older `coordinator` type needs a different procedure, since a change of type replaces its whole `multiagent` block.